**From a request to a ranked list of tools**

Getting from Claude's plain-language request to a short list of relevant tools begins with turning the request into a vector in the space that the tool embeddings already occupy. That vector is compared with every tool's vector using cosine similarity, which scores their closeness. Sorting on the score and keeping the top N tools completes the lookup. Embedding, scoring and ranking together make up the semantic tool search process in "Tool search with embeddings", a Python recipe from the Claude Cookbook.